# Decision guide: effort, task budgets, `budget_tokens` or fast mode on the Claude API

Four Claude Platform controls touch cost, budget or speed, and they answer different needs.

**You want to move along the line between cost and quality.** Use the effort parameter. It offers levels, and each one is a different trade between what you spend and the quality you get. Effort interacts with thinking, so choose the two settings together. The first choice isn't permanent: a conversation's effort can be changed partway through, in either of two ways.

**You want the model to know its budget and plan its work around it.** Use a task budget. The model sees the budget and paces itself to it. Task budgets need a beta header and a supported model. Before relying on one, look up what it counts and what happens when it runs out.

**You are configuring extended thinking.** The parameter to look at is `budget_tokens`, one of the extended thinking parameters, which is subject to its own requirements. Despite the shared word, it belongs to a different feature from task budgets.

**You want speed.** Consider fast mode, and settle these points first:

- Is your model supported? Fast mode covers specific models, and some of them need a beta header.
- Is it available on your platform, and do you have access?
- What is its pricing, and to which tokens does that apply?
- Does your request use anything that fast mode can't be combined with?
- What does it speed up? The documentation answers this in terms of output tokens per second versus time to first token.

Fast mode also has rate limits and a documented fallback pattern, both of which belong in the plan.